**Which host does the BigID plugin for Claude talk to?**

It connects to `bigid-mcp.bigid.cloud`. The BigID plugin on the Claude marketplace bundles the official BigID MCP connector, which appears among the plugin's included items under the name Bigid, and `bigid-mcp.bigid.cloud` is the address shown for that connector. The plugin's other included items are skills, such as `bigid-access-graph` and `bigid-security-posture`, and the connector is the only item for which a host is listed.